An IT administrator is uneasy about giving one all-purpose agent to a large team, because some steps should be controlled by only a few people. Notion's approach with Claude Managed Agents splits the work by stage. Product manager Eric Liu said Notion created a separate Claude agent for each stage: one that investigates, one that plans and one that builds. The benefit, he explained, is that each agent can have its own permissions, its own contexts and its own automations. His example was that the review agent is managed by a few people, while many people can manage the investigator agent. Following that pattern, the administrator would set who manages each stage's agent separately instead of applying one set of rules to all the work.